A developer-productivity report counts Claude sessions for an engineering team, and it always shows just one batch's worth. The shared loop behind it continues only while a "more results" flag is true, which works for the report's other lists.

The Compliance API has two pagination schemes, cursors (`after_id` and `before_id`) and page tokens (`page`), and both normally return `has_more` to signal when to stop. The local and remote session endpoints are the exception. They return `next_page` without `has_more`, so a loop that reads the missing flag as false quits after the first response.

For session endpoints, the loop passes `next_page` back as `page` and ends when `next_page` is `null`. The other paginated endpoints keep using `has_more` as their stop signal.